Sofia keeps report files in a folder outside her project and asks Claude Code to publish one as a web page. She has already added an allow rule for the `Artifact` tool, yet Claude Code still asks, and on another attempt refuses the file.

This concerns Claude Code artifacts, live pages published to a private claude.ai URL. Outside `bypassPermissions` mode, when Claude publishes from a file it can't read without your approval, Claude Code asks before publishing or refuses the file (in auto mode, the classifier's review stands in for approval). An allow rule for the `Artifact` tool doesn't count as that approval. The fix is to make the folder a working directory, so Claude can read its files without asking. Sofia adds it with `--add-dir` when launching Claude Code, or with `/add-dir` during the session.